**Q: I'm logged in to the QuickDesign CLI, but I've also exported `QUICKDESIGN_TOKEN` in my shell. My understanding is that the variable wins. Correct? And is there a similar variable for pointing it at another server?**

Correct. In `@quickdesign/cli`, `QUICKDESIGN_TOKEN` overrides the stored token and takes precedence over `auth.json`, the file at `~/.config/quickdesign/auth.json` where `quickdesign login` saves credentials. It can also be set for a single command:

```bash
QUICKDESIGN_TOKEN=<supabase-jwt> quickdesign spy brands
```

For the server address, the variable is `QUICKDESIGN_BASE_URL`. It overrides the API base URL, which defaults to `https://app.quickdesign.io` when nothing else is set.